A Claude Code cloud scheduled task that must contact your own services directly, or any domain beyond the default allowlist, needs either its environment's network access edited before the run or a separate environment created in advance. The default allowlist covers package registries, cloud provider APIs, container registries, and common development domains. That list is what runs get in the **Default** environment, whose settings are **Limited** network access plus a checked **Allow package managers** box. Cloud scheduled tasks, earlier named routines, are in research preview.